Timing how long a Claude API call takes to produce its first visible text means noting the clock before the request and again when a chunk with non-whitespace content appears. The complete message and its token usage are still available after leaving that loop early. With the Anthropic Python SDK's `AsyncAnthropic` client, the Claude Cookbook does this through `client.messages.stream`, `stream.text_stream` and `stream.get_final_message()`:

```python
import time
from anthropic import AsyncAnthropic

async def measure_ttft(client: AsyncAnthropic, message: dict):
    start_time = time.time()
    first_token_time = None
    async with client.messages.stream(
        model="claude-sonnet-5-5", max_tokens=4096, messages=[message]
    ) as stream:
        async for text in stream.text_stream:
            if text.strip():
                first_token_time = time.time() - start_time
                break
        response = await stream.get_final_message()
    print(response.usage.input_tokens, response.usage.output_tokens)
    return first_token_time
```